Suppose an eval of a Claude app crashes partway through its test cases. A runner that planned to save everything in a single batch at the end loses all the work it had finished. To avoid that loss, the runner should write row by row, adding each case's result to `results.jsonl` (the per-case results file) at the moment that case is done.